Version 2.1.331 is the earliest Claude Code release that Anthropic's changelog of November 23, 2026 names for trying a new experimental feature on cloud providers. A user on Microsoft Foundry, Amazon Bedrock, Claude Platform on AWS, or Google Cloud's Agent Platform updates to that version or a later one and then checks the requirements. The last step is launching a terminal session with the feature turned on:

```
CLAUDE_CODE_EXPERIMENTAL_CODE_MODE=1 claude
```

The feature these steps enable is Code Mode.